# Briefing: Reviewing a Chart Before It Is Shared

**Purpose.** This briefing summarizes what the data-visualization skill in Anthropic's Data Analyst plugin expects of a chart's text, emphasis and accuracy, for anyone checking a colleague's figure.

**Title and subtitle.** Read the title first and ask whether it states a finding. The skill contrasts two versions: "Revenue grew 23% YoY" beats "Revenue by Month". The subtitle has a separate job, which is to supply context such as the date range, any filters applied and the data source.

**Emphasis.** Color is there to encode data, so any color that only decorates is a fault. The key insight should appear in a bright accent color against elements that are otherwise grey.

**Labels and annotations.** Three checks apply:
- Axis labels are not turned 90 degrees when that can be avoided. Shortening or wrapping them is the preferred fix.
- Data labels, the precise values printed on a chart, appear on key points and not on every single bar.
- Specific points worth noticing are called out with text annotations.

**Accuracy.** Where several charts are meant to be compared, confirm that they use the same axis range. Where the data is uncertain, look for error bars, confidence intervals or ranges. Every axis needs a label, and the skill's wording on this is direct: "Never make the reader guess what the numbers mean".